**Q: Rate limit errors from Claude: am I on the hook for backoff, or does the Anthropic SDK do anything?**

The Anthropic SDKs handle it. They automatically retry 429 responses and 5xx errors with exponential backoff, and the default is `max_retries=2`. When you need more attempts or fewer, change `max_retries`.

One kind of 429 doesn't clear with retries. If your usage tier's monthly spend cap is reached, the response has no `retry-after` header and retries fail until access resumes. On the Messages API you can recognize that case by `error.details.error_code`, which is `enforced_spend_limit_reached`. Raising `max_retries` does nothing for it.